**What decides whether Claude Sonnet 5.5's mid-task comment arrives as `thinking` or `text`?**

*Same agent, same run, both block types. It looks random to me.*

Length decides it. Claude Sonnet 5.5 shares this behavior with Claude Sonnet 5.6 and Claude Opus 5.6. When one of these models writes a note between tool calls that runs longer than a sentence or two, the Claude API returns it as a progress update (a beta feature) in a `thinking` block. A remark shorter than that stays a `text` block.

So a quick "Found the config file." can arrive as `text`, while a longer account of what the model learned and what it will check next becomes an update. To capture all the commentary from these three models, read both block types.